`project_name` holds a claude.ai project's name in responses from Get Chat Project Usage and Get Project Usage, two Claude Enterprise Analytics API endpoints. It sits alongside `project_id`, which is the value to compare with `claude_project_id` in a row of a Usage and Cost Analytics API report grouped by project (beta). When the two IDs are equal, that `project_name` labels the row. Either endpoint can leave a project without a name, so a matched ID doesn't guarantee a label.